**Can I drop every `descriptive` row from my Security posture export? I figure they're all just informational.**

Some are, but the label is broader than that. In claude.ai Security posture, `descriptive` means that a control is not rated. Information-only controls such as `allowed_invite_domains` get it because they have no recommended value to compare against, so they are reported without a rating. They stay `descriptive` even after someone attests them, that is, records a statement of how the organization stands on the control.

Two other cases share the same result: controls that do not apply, and controls that could not be read. Filtering out everything marked `descriptive` would remove those rows as well, including the ones that could not be read.